**`ekey_` and `wrkspc_`: two prefixes in the CMEK flow**

`ekey_` marks an external key ID and `wrkspc_` marks a workspace ID in the Claude Platform Admin API procedure for customer-managed encryption keys (CMEK). An external key ID arrives in the `id` field of the create response:

```json
{
  "type": "external_key",
  "id": "ekey_<id>",
  "display_name": "<friendly-name>"
}
```

That `ekey_<id>` value is needed twice, once to validate the key and once to attach it. The `wrkspc_` ID appears in the attach call, where it names the workspace. Attaching can't be undone.